Strategic planning agents that synthesize inputs from finance, operations and product teams are one illustration of a high-leverage complex use of AI agents. Contract lifecycle management connecting legal through procurement is another, as is customer intelligence that feeds into sales strategy. These three examples are given by the 2026 State of AI Agents Report on claude.com, in its discussion of organizations preparing to tackle harder problems with AI.